**Reading a field out of nested data**

Pulling a field from a JSON column in PostgreSQL or Redshift depends on the wanted result: `json_col->>'field_name'` yields text and `json_col->'field_name'` yields JSON. MySQL offers `JSON_EXTRACT(col, '$.field')` or `col->>'$.field'`. A colon does the job in Snowflake (`variant_col:field_name`) and in Databricks (`json_col:field_name`), where `GET_JSON_OBJECT()` is the alternative. For structs, both Databricks and BigQuery use a dot, as in `struct_col.field_name`. These forms are collected in `references/sql-dialects.md` of the data-context-extractor skill, within the data plugin in Anthropic's knowledge-work-plugins repository.